**Glossary: four betas for tool-using Claude applications, September to November 2025**

**Tool helpers.** Additions to the Python SDK and the TypeScript SDK, released in beta on September 17, 2025. They simplified creating and executing tools in two ways: type-safe input validation, and a *tool runner* that automated tool handling within a conversation.

**Context editing.** A set of strategies for managing conversation context automatically. The beta opened on September 29, 2025 with one capability, which cleared older tool results and tool calls when a conversation approached its token limits. A second arrived on October 28, 2025: thinking block clearing, identified as `clear_thinking_20251015`, which brought automatic management to thinking blocks.

**Memory tool.** A tool through which Claude could store information and consult it across conversations. Its beta also began on September 29, 2025, and on February 17, 2026 it stopped requiring a beta header. Where context editing removed material from the conversation in progress, the memory tool carried information from one conversation to another.

**Structured outputs.** Guaranteed schema conformance for Claude's responses, in beta from November 14, 2025. *JSON outputs* returned structured data responses, and *strict tool use* produced validated tool inputs. The launch covered Claude Sonnet 4.5 and Claude Opus 4.1 and required the beta header `structured-outputs-2025-11-13`. On January 29, 2026 the feature left beta on the Claude API for Claude Sonnet 4.5, Claude Opus 4.5 and Claude Haiku 4.5, while remaining in beta on Amazon Bedrock and Microsoft Foundry.

Two of these entries deal with tool inputs and are easy to confuse. Type-safe validation was part of the Python and TypeScript SDK helpers, whereas strict tool use was part of structured outputs, with its own beta header and model list.